# Five misconceptions about programmatic tool calling

Programmatic tool calling is the Claude API feature in which Claude's code, running in a code execution container, calls your tools. It needs the code execution tool at `code_execution_20260120` or later and a supported model such as `claude-opus-5-6`. A tool's `allowed_callers` field lists the contexts that may call it.

**"Listing only code execution locks out direct calls."** The value `["code_execution_20260120"]` steers `claude-opus-5-6` strongly toward calling the tool from code alone, yet the API enforces no hard block. Any tool you define can still arrive as a direct `tool_use`, and the client needs a path for it. The field is not a security boundary.

**"Then the field is only a hint."** It does two concrete jobs. It shapes how the tool is presented to Claude, and it is validated against the `tool_choice` in the request.

**"Enabling both callers is the best default."** `["direct", "code_execution_20260120"]` does allow both routes. Selecting a single caller for each tool is preferred, because Claude gets clearer direction about the tool.

**"An idle container is lost."** After about 5 minutes of inactivity the container is checkpointed. Send a request with its ID and it is restored, provided the container is still within 30 days of its creation, the point at which it expires.

**"`expires_at` tells me when everything ends."** Responses return `expires_at` in the `container` field. It is a shorter rolling timestamp that omits the 30-day limit. It also cannot serve as the deadline for a tool result: a pending call times out after about 4 minutes, and `expires_at` on the paused response comes after that.